**Three credential problems, one status code, in Linked billing**

No credential was sent, the credential isn't valid, or it came from a Workload Identity Federation rule without the `workspace:developer` scope. Any of these three problems stops an app from checking a customer's link or ending it through the Claude API. Linked billing, a feature of the Claude Platform OAuth beta, reports all of them as `401`. The meaning is identical whether the app called the status check at `GET /v1/user_profiles/{id}` or the unlink endpoint at `POST /v1/user_profiles/{id}/unlink`.